**Adding managed policy from an application that embeds Claude Code**

Administrators aren't the only source of managed policy in Claude Code. A host application that embeds it can contribute further policy of its own, and permission allow rules may be part of that contribution so long as the admin hasn't set the `allowManaged*Only` locks. The host passes this policy through the SDK, using the option named `managedSettings`.